**`read:plugins` and `write:plugins` across the marketplace endpoints**

`read:plugins` on an Enterprise Admin API key lets you list and retrieve plugin marketplaces through the Claude Enterprise Plugins API. `write:plugins` is the scope for setting a marketplace's default installation setting. The validation endpoints, `validate_repository` and `validate_archive`, take either of the two even though they use `POST`. A key whose only scope is `read:org_audit` or `read:compliance_org_data` cannot run a validation.